`resources/list` is the request that a Model Context Protocol (MCP) client sends to discover which resources a server makes available. In the 2026-07-28 specification the operation supports pagination and caching, and the `cursor` value in `params` is optional.

```json
{
  "jsonrpc": "2.0",
  "id": 1,
  "method": "resources/list",
  "params": {
    "cursor": "optional-cursor-value"
  }
}
```

This example is shortened: a real request MUST also include the required `_meta` request metadata fields.